**Q: I filtered Claude Code hook execution events by `hook_source="projectSettings"` and got zero rows, though that filter works on `hook_registered`. Why?**

The attribute has a different value set on the execution events. For `claude_code.hook_execution_start` and `claude_code.hook_execution_complete`, Claude Code's OpenTelemetry export sets `hook_source` to either `"policySettings"` or `"merged"`. Values like `"projectSettings"` belong to `claude_code.hook_registered`.

Both execution events share these other attributes:

* `hook_event`: the hook event type, such as `"PreToolUse"`
* `hook_name`: the full name with its matcher, such as `"PreToolUse:Write"`
* `num_hooks`: how many hook commands matched
* `managed_only`: `"true"` when only managed-policy hooks are allowed

Use `hook_name` when you need to separate executions by matcher.